A tester at a recipe-planning startup clicks Connect on the team's new Claude connector. The browser opens `/authorize` on the same host as the MCP server, and sign-in fails there. Marco, the developer, is confused because he never built a login page at that address.

This symptom means Claude couldn't read the server's protected resource metadata. That is the RFC 9728 document from which Claude learns which authorization server to use. Without it, Claude falls back to treating the MCP server's own origin as the authorization server, so the browser is sent to a sign-in page that doesn't exist on that server.

Marco should look at why the metadata is unreadable. From a public network, this request should return `200` with valid JSON:

```bash
curl -i https://your-server.example.com/.well-known/oauth-protected-resource
```

If his MCP endpoint has a path such as `/mcp`, he requests `/.well-known/oauth-protected-resource/mcp`.